**Inspecting the steps of a workflow**

A workflow on Claude Platform, in which code sends several requests to Claude in a set order, makes each step its own request. The developer can therefore log a step, grade it, and check it before the next one runs. In a support ticket workflow, for example, code can check that the sorting request returned one of the three expected kinds (refund, technical question, or general question) and send any other answer to a person.